**Q: Does `ant apply` only handle agents? I also want to poke at the Claude Managed Agents API from bash without writing an SDK script.**

It covers more than agents. The `ant` CLI's `ant apply` command syncs agents, environments and skills for Claude Managed Agents (beta) from version-controlled files, for example agent files under `agents/<agent-name>/`. It works alongside `claude-lock.json`, where it records the agent ID.

```
ant apply
```

For driving the API from the shell, the CLI offers the `--transform` option and `@file` inlining. One caution applies once an agent is managed through files: make changes by editing the file and re-running the command, because an update made outside the files causes the next `ant apply` to refuse to run.